Getting Cowork's side-by-side carousel, which displays Canva designs correctly, depends on sending all the designs together in one grouped response. A layout with a separate block per design breaks instead:

```
Hero 1 — Multi-property portfolio
[Show Image]
View in Canva: https://canva.com/d/xxx
```

Each image in that layout ends up as a gray placeholder. Anthropic's canva-creator skill (small-business plugin) records this in its gotchas file and tells Claude to group the designs, then place a single prompt under the carousel asking the owner which one to keep.